A teacher who codes a flashcard generator on weekends wants to poke around a big API response: open one branch, close it, jump to a word. Until now she has pasted the text into a browser-based viewer.

The `ant` CLI for Claude Platform has this built in. Its interactive explorer is a fold-and-search interface that runs in the terminal and is meant for large responses. The arrow keys expand and collapse nodes, `/` starts a search, and `q` exits.

List and retrieve commands open the explorer by default when they are connected to a terminal. When piped, they print indented JSON instead. To ask for the explorer by name, she passes `--format explore`:

```bash
ant models list --format explore
```